**Natural-language queries in semantic tool search**

Embedding-based semantic tool search lets Claude look for tools in natural language rather than by exact tool name. In the Claude Cookbook's Python recipe "Tool search with embeddings", which uses `claude-sonnet-5-5`, example queries are "I need to check the weather" and "calculate investment returns". The search compares the meaning of the query with the meaning of each tool definition, both represented as embedding vectors, so a description of the need serves as the query.